Two teams at an airline share a baggage-message sorter that answers without reasoning first. The original runs Claude Sonnet 4.6 on Microsoft Foundry (hosted on Anthropic). The second team deploys on Microsoft Foundry (hosted on Azure) and plans to copy the configuration unchanged.

The model choice won't carry over. Microsoft Foundry (hosted on Azure) has the shortest list of models for turning off thinking through the Messages API, six in total: Claude Opus 4.8, Sonnet 5 and Haiku 4.5, plus Claude Opus 5, Haiku 5.5 and Sonnet 5.5 at `high` effort or lower only. Claude Opus 4.7, Opus 4.6, Opus 4.5 and Sonnet 4.6 are listed for Microsoft Foundry (hosted on Anthropic) but not for the Azure-hosted option.

All six Azure-listed models also appear on the Anthropic-hosted list, so both teams can share one. If they choose Claude Sonnet 5.5, `thinking.type` is `between_tools`. For Claude Opus 5 or Haiku 5.5, it's `disabled`.